Halfway through a seating chart, a wedding-planning assistant on Claude Fable 5.2 starts returning 400 on every message. A release reworded a tool, and the original wording is gone.

The earlier thinking blocks now fail the prefix check, since `tools` differs from when Claude produced them. The beta value `"drop_block"` recovers the chat: the API drops the invalid blocks and the request succeeds. In Python, with thinking on:

```python
response = client.beta.messages.create(
    model="claude-fable-5-2",
    max_tokens=16000,
    thinking={
        "type": "adaptive",
        "block_binding": {"prefix_mismatch_behavior": "drop_block"},
    },
    tools=tools,
    messages=messages,
    betas=["thinking-binding-controls-2026-08-01"],
)
```

The setting acts only on the request carrying it, and the blocks stay invalid while the change remains, so it belongs on this conversation's later requests too. Dropped blocks aren't billed, but dropping them can cost more. The app should flag the affected conversation rather than send `"drop_block"` everywhere to hide errors.